**`not run: a file here has the name of this option`**

Claude Code reports `not run: a file here has the name of this option` when it holds back a command because a file in the current location has the same name as a command option. The message includes a fix. Rerun the command with that fix applied, for example by writing `./*` in place of `*`.